**Q: A customer told me our GoHighLevel bot made up an answer. Can the AI Agents for GoHighLevel plugin help me find out what went wrong, and test a bot before launch next time?**

It can do both through its `review-agent-answers` skill. The skill checks how a GoHighLevel AI agent really answers customers. It looks for answers that are wrong, invented or unhelpful, and it identifies their cause, which is what you need for the made-up reply. The same skill can test an agent with sample questions before launch, so you can see how a new bot responds ahead of going live. The skill is one of eight in this MakeBox plugin, which is listed in the Claude plugin marketplace.